A "show reasoning" panel in a C# app stays blank for some Claude models until the request asks for the text. The affected models are Sonnet 5+, Opus 4.7+, Fable 5/5.1/5.2 and Mythos 5/5.1/5.2, on which the display of thinking is omitted by default. The blank panel reflects that default. Summarized thinking text is an opt-in, made in the Anthropic C# SDK through one property of `MessageCreateParams`:

```csharp
Thinking = new ThinkingConfigAdaptive { Display = Display.Summarized },
```